`Anthropic::AWSClient`, the Ruby client for Claude Platform on AWS (Anthropic-operated access to the Claude API through AWS infrastructure), takes two required settings: an AWS region and a workspace ID. They can be passed as constructor arguments or read from the environment variables `AWS_REGION` and `ANTHROPIC_AWS_WORKSPACE_ID`. Neither setting has a default fallback, and the clients for the other SDK languages need the same pair.

```ruby
# Values passed as constructor arguments
client = Anthropic::AWSClient.new(aws_region: "...", workspace_id: "...")

# Values read from AWS_REGION and ANTHROPIC_AWS_WORKSPACE_ID
client = Anthropic::AWSClient.new
```